**`Citations` names two different fields in the Anthropic Go SDK**

`Citations` appears on both sides of a Claude API call that uses search results (`search_result` blocks carrying text the developer retrieved). On the request, `SearchResultBlockParam.Citations` takes an `anthropic.CitationsConfigParam` and enables citing for that block. On the response, `TextBlock.Citations` holds the cited text for each text block. The first is something you write, and the second is something you read.

```go
// Request: enable
result := &anthropic.SearchResultBlockParam{
    Source:    "https://docs.example.com/webhooks",
    Title:     "Webhooks",
    Content:   []anthropic.TextBlockParam{{Text: "Failed deliveries are retried three times."}},
    Citations: anthropic.CitationsConfigParam{Enabled: anthropic.Bool(true)},
}

// Response: read
for _, block := range response.Content {
    if tb, ok := block.AsAny().(anthropic.TextBlock); ok {
        fmt.Printf("%+v\n", tb.Citations)
    }
}
```